**I'm not using interleaved thinking, so why are there `thinking` blocks between Claude Sonnet 5.6's tool calls?**

Those are most likely progress updates, which are independent of interleaved thinking. A progress update (beta) is a note that Claude Sonnet 5.6 and other supported models write just before a tool call, and the Claude API delivers it as its own `thinking` block. Updates appear whether interleaved thinking is in use or not, and one response can contain both.

They probably look blank to you because the default thinking `display` on these models is `"omitted"`. Set `display: "updates"` with the `thinking-display-updates-2026-08-18` beta to read them. With that setting, any `thinking` block that has text is an update.